After a check of the beta Access Transparency transparency log, you can see which signed state was accepted and how each event fared. The output lists the origin, the checkpoint's root hash and tree size, and the earlier tree size used as the append-only starting point. Events are tallied as Verified, Pending, Not logged or Failed, where Verified says the log commits, at the event's index, a leaf rebuilt from what was served. For line-by-line JSON objects in place of the default printout, give `axt-verify` the `--json` flag.